Beatrice, a law firm partner, has twenty minutes to cite-check a memo on a trademark license before a client call. She needs to know which authorities deserve attention first.

The `/ip-clause-review` skill in Anthropic's claude-for-legal repository (ip-legal plugin) has Claude tag every cited statute, regulation, case or treatise by where it came from. Citations retrieved from a legal research connector carry `[Westlaw]`, `[statute / regulator site]` or the MCP tool name. Web-search citations carry `[web search — verify]`. Those recalled from training data carry `[model knowledge — verify]`. Citations from the counterparty draft or house files carry `[user provided]`.

According to the skill, citations tagged `verify` carry higher fabrication risk and should be checked first, which gives Beatrice her order of work. The tags are never to be stripped or collapsed.